**Q: I administer Claude Code for our team with `allowManagedPermissionRulesOnly`. I understood that it only governs permission rules, so why is the sandbox behaving differently now?**

That understanding predates version 2.1.359. In that release (January 5, 2027), Claude Code made a breaking change so that `allowManagedPermissionRulesOnly` also covers the sandbox, with HTTP hooks included.

Access for sandboxed work is granted through two settings:

- Allow sites in `sandbox.network.allowedDomains`.
- Allow folders in `sandbox.filesystem.allowWrite`.

If a site or a folder your team relies on became unavailable after the upgrade, add it to the matching list. Include your HTTP hooks in that review, because the change covers them as well.